After two days of learning the Claude Agent SDK's Python API, data analyst Maryam Ncube hears that her team will do its daily work in Claude Code. She wonders whether she has to start learning from zero.

She does not. The Agent SDK and Claude Code rest on the same underlying primitives, namely tools, sub-agents and hooks, so the mental models learned with the SDK transfer directly to Claude Code.

Her design questions stay useful. When the model should decide whether to use a capability, she thinks of a tool. When something must happen automatically on an event, such as a prompt being submitted, she thinks of a hook. When a job should go to a worker with its own isolated context, she thinks of a sub-agent. One limit applies: the exercises in Anthropic's Agent SDK workshop target the SDK's Python API and cannot be run in Claude Code.